A developer building an operations console for a warehouse-robotics firm reads events from the Activity Feed and wants to locate each Access Transparency event in the organization's tamper-evident record. She was about to search by activity ID, a lookup that does not exist.

The position arrives on the event. With the transparency log (beta, for eligible Access Transparency customers), `anthropic_access` and `cmek_preserve` events from `GET /v1/compliance/activities` include the integer `transparency_log_leaf_index` whenever the event has a leaf, meaning an entry in the log. No other activity type ever has this field.

The log assigns the index at the moment it appends the event. The index is not among the fields that form the leaf, so she leaves it out when rebuilding the leaf's bytes.